AWS CloudTrail can record Claude Platform on AWS traffic, the offering in which Anthropic operates the Claude API and AWS supplies authentication and billing. Its reach is set by the AWS gateway: any request routed through that gateway can be captured. Some Claude Console pages send their requests straight to Anthropic and skip the gateway, and CloudTrail has no way to record those.